**Office hours transcript: the connector that changes its mind**

*Question.* "My agent on Claude Fable 5.1 gets tools from a third-party connector. After a reconnect the list is different, and one tool keeps its name but has a reworded description. My earlier thinking blocks stop validating. Can't I just announce the update?"

*Answer.* The failure comes from preserved thinking. Each `thinking` block's signature covers the set of `tools`, so a rebuilt list no longer matches. The announcement you have in mind is `tool_addition`, from the `mid-conversation-tool-changes-2026-07-01` beta. It points at a tool by reference, which leaves it no means of carrying new wording for a name that already exists. A connector that re-lists like yours lacks a natural append-only form, one that adds without altering what was sent.

*Follow-up.* "So it's impossible under that beta?"

*Answer.* Strictly speaking it can be done. Give the revised tool a different name and declare it with `defer_loading: true`. Bring it in using `tool_addition`, and retire the original name using `tool_removal`.

*Follow-up.* "Which approach would you pick?"

*Answer.* That turns on a second beta, `inline-tools-2026-09-15`. Where it is available to you, send the changed definition by value. Where it is not, the recommendation is to skip the renaming and freeze: capture each tool's text once and replay it for the whole life of the conversation, whatever the connector reports later. The model works from an outdated description, and in exchange the earlier reasoning stays valid.